**Claude Code's `rm` check**

The `rm` check is a safeguard that Claude Code 2.1.347 added on December 14, 2026, for macOS, Linux and WSL. It refuses an `rm` that targets your home folder, the whole disk or a top-level system folder, and it does so even when the command is inside a script. There are two exceptions: the check does not apply on self-hosted runners, and it does not apply when Claude Code uses a temporary config folder.